**Q: Why do users of Claude Desktop on 3P have to approve our gateway URL? I'd like it to just apply.**

`inferenceGatewayBaseUrl`, a string available since version 1.2581.0, holds the full URL of the inference gateway endpoint, and it is marked consent required. When a bootstrap server delivers the value, it applies only after the user approves it. The exception is when machine-scoped device management set that bootstrap server's address. The `trustBootstrapDelivery` key overrides this default.

To avoid the approval step altogether, set the URL in an MDM profile, the local configuration file or the Enterprise Admin Console. A value from any of those three needs no approval.